**Q: Why can't I add a spend tag to a chat on my phone, or to one inside a project?**

Neither place supports chat and session tags on Claude Enterprise. Chats in a project, and Claude Code with a project set, use the project's tags instead.

These tags also don't work on:

- Incognito chats and Claude Mobile
- Remote Control, self-hosted runners, and Cowork scheduled tasks in the cloud
- Claude for Office, Claude in Chrome, Claude Design, Claude in Slack and Microsoft Teams, Claude Meetings, Artifacts, and voice mode
- The Claude API or the Claude Console
- Claude Code through Amazon Bedrock, Google Cloud Vertex AI, a gateway, or an API key

Claude Code on the web does support session tags.